**Q: I drilled down into `always_ask` under the bash permission policy expecting some extra fields, and I can't find any. Am I missing something, or is it really empty?**

It really is empty. In the `anthropic_beta_agent` data source of the Anthropic Terraform provider (public beta), which reads a Claude Managed Agents agent, the nested schema for `tools.agent_toolset_20260401.configs.bash.permission_policy.always_ask` lists no attributes of its own. Its two siblings under the `bash` tool's `permission_policy`, `always_allow` and `auto`, are likewise empty. The `edit` tool follows the same pattern: `always_allow`, `always_ask` and `auto` under `tools.agent_toolset_20260401.configs.edit.permission_policy` are typed as Attributes, yet none of them has any further fields to read.